**Q: I need Chromium to run inside Claude Code's sandbox on Linux. I heard there's a setting for nested user namespaces and that it's harmless to enable. Correct?**

The setting exists, but it isn't harmless. Claude Code 2.1.305 added `sandbox.allowNestedUserNamespaces` so that sandboxed commands on Linux can create user namespaces. The changelog names Chromium and rootless podman as the examples.

The same entry carries a warning: "this lets them get around the sandbox's file protections". In other words, sandboxed commands that are allowed to create user namespaces can bypass the protections that the sandbox puts on files. Enabling `sandbox.allowNestedUserNamespaces` for Chromium means accepting that weakening for your sandboxed commands.